**Looking up one Plugin by its ID in the Claude API**

When a caller already knows a Plugin's ID and needs that one Plugin, there is no need to go through the full list of an organization's Plugins. The Claude API offers a direct lookup: the ID goes into the path in place of `{plugin_id}`, and the request is sent with the GET method. This lookup is called Get Plugin.

```
GET /v1/organizations/plugins/{plugin_id}
```